**Can the supplier escape skill just save the NCR and RFQ to files and skip the long reply?**

No. The `supplier-escape-to-alternate-source` skill in the Claude for Manufacturing plugin tells Claude to print every document it produces, such as the nonconformance report (NCR) or the request for quotation (RFQ), in full in the reply. Saving a copy is fine, as Word or Excel and never `.txt`, but a file cannot replace the reply. The skill's reasoning is that the person reads the reply, where every delimited block and outbound check lives, so "a document only on disk has been neither seen nor checked."